**Ambiguous call when enabling Claude cache diagnostics in Java**

*`previousMessageId(null)` won't compile on `DiagnosticsParam.builder()`. It's turn one, so I have no previous message. What goes there?*

Null is the right value on the first turn, but it needs a `(String)` cast. Without the cast, the call is ambiguous. In the Claude API Java SDK, the first request enables cache diagnostics like this:

```java
.diagnostics(DiagnosticsParam.builder().previousMessageId((String) null).build())
```

On later turns, supply the id of the preceding response, called `previous` here:

```java
.diagnostics(DiagnosticsParam.builder().previousMessageId(previous.id()).build())
```

Mark the block you are caching with `CacheControlEphemeral` as well. Cache diagnostics are non-beta, so the requests go through `client.messages()` with `MessageCreateParams` from `com.anthropic.models.messages`.